The speed-to-lead digest, the summary that Anthropic's Small Business plugin gives an owner after scheduled runs, lets the owner approve drafted lead replies as a batch. Saying "send the qualified ones" or "send all" gives that approval. Until the owner has approved an item, the digest does not describe it as answered or booked; it stays listed as a draft waiting for approval.